When a legal data connector cannot serve a request, returning a clean error is preferred to letting the call time out. Anthropic's legal plugins already include a fallback for a connector that isn't responding, and providers are asked to design both their rate limits and their errors to degrade gracefully. This guidance for MCP (Model Context Protocol) servers comes from CONNECTORS.md in the Claude for Legal repository, anthropics/claude-for-legal.